**My script asks Claude for fresh test cases every time I run my prompt evaluation. Is that how it's meant to work?**

It's better to generate the evaluation dataset and then save it to a file, so you avoid regenerating it constantly. The Claude Academy course "Claude with Amazon Bedrock" does this in Python right after calling `generate_dataset()`, its function that asks Claude for test cases and returns the parsed JSON:

```python
dataset = generate_dataset()
with open("dataset.json", "w") as f:
    json.dump(dataset, f, indent=2)
```

The code opens `dataset.json` for writing and stores the test cases there as JSON indented by two spaces. In the course's example, the file holds an array of objects, each with a `"task"` key describing an AWS coding task.